Before moving a Claude Enterprise MCP tunnel to a new certificate authority (CA), line up someone with the Owner or Primary Owner role, who opens the tunnel in claude.ai under **Organization settings > Tunnels**. Confirm that the tunnel can take one additional CA. You also need to reach every install from a terminal that has OpenSSL 3. Running `helm upgrade` takes the recorded chart version and digest, though a recovered digest works too.